Skills from MCP servers, supported in Claude Code v2.1.331 or later (v2.1.347 or later for claude.ai connectors), lack several features of local skills. An MCP skill can't use `!` commands, it can't use `@` file references, and it gets no substitution of `${CLAUDE_PROJECT_DIR}` or `${CLAUDE_SESSION_ID}`. Claude Code ignores these features because the MCP server, and not a local file, supplies the skill's content.